**From spreadsheet to live inventory**

Fatima administers her company's Claude Platform organization and tracks its access credentials in a spreadsheet. She asked a developer for a Rust tool that shows them all, edits one, and also issues and destroys them. The credentials are API keys, and the Anthropic Rust SDK's beta resource `client.beta().organization().api_keys()` handles the first two wishes only.

`list(ApiKeyListParams)` calls `GET /v1/organizations/api_keys` and returns `Page<BetaApiKey>`, a page of keys. `retrieve(ApiKeyRetrieveParams)` calls `GET /v1/organizations/api_keys/{api_key_id}`, and `update(ApiKeyUpdateParams)` sends `POST /v1/organizations/api_keys/{api_key_id}`. Awaiting either of those two returns a `BetaApiKey`. The resource offers no create method and no delete method, so the developer tells Fatima that issuing and destroying keys cannot be built on it.

```rust
// params is an ApiKeyListParams; awaiting yields Page<BetaApiKey>
client.beta().organization().api_keys().list(params).await
```